A subtitle-translation service on the Claude API is weighing lower effort and a different model. The developer remembers a savings figure from some months ago and is about to paste it into the plan.

Per-model figures change with each model release, so a remembered number is the wrong input. A lever's savings ceiling is sized from two things: the workload's measured or estimated spend components, and the measured expectations Anthropic quantifies on its Cost Optimization page. Any per-model figure comes from a freshly fetched copy of that page. For effort or model choice, the published tradeoff curves are applied to the biggest spend concentrations and carried as a range, since the quality cost is unknown until an eval runs.

If the page cannot be fetched, the ceiling is carried as a relative bucket such as "largest" or "medium". Published figures remain directional, not guarantees, until validated on the project.